When a read needs the date that a Schwab account was opened, `schwab-as-list-account-owners` cannot supply it. The only date that tool gives is `linkedToMasterDate`, the day the account was linked to the firm's master account. The Claude for Financial Advisors plugin therefore directs Claude to `schwab-as-list-accounts` for the opening date. The field to take there, which `schwab-as-list-profiles` returns as well, is `establishedDate`.